**Worked example: planning an island trip with the Rome2Rio plugin**

Suppose a traveller wants to get from an inland town to an island and has not decided how. The steps below follow what Rome2Rio's listing in the Claude marketplace on claude.com says about the plugin.

**Step 1: Add the plugin.** The traveller finds Rome2Rio, whose tagline is "Discover how to get anywhere", and selects "Add to Claude". By the listing's account, the plugin helps people figure out how to get anywhere in the world.

**Step 2: Ask for the trip.** Any trip can be requested, the listing says, whether it is a local route or a global journey. Ways to get there by train, bus, ferry, car or flight, or by combinations of them, are said to appear instantly and together. For an island, a combination such as a train followed by a ferry is the kind of option the traveller would look for.

**Step 3: Compare.** The traveller views the options on the map and weighs what the listing says each door-to-door route option includes: travel times, connections and estimated prices.

**Step 4: Look for schedules.** Rome2Rio also shows schedules and ticket details, but only when they are available, so the traveller may or may not see them for this trip.

The example touches two of the three uses that the listing names, comparing transport modes and mapping a complex itinerary. The third, making on-the-go decisions, would apply if the traveller's plans changed partway through the journey.